More than 400,000 sessions a week, and 10 million in total so far: those were the figures that an Anthropic case study gave for use of the Claude Code coding agent inside one company's terminal. The terminal in question belongs to Warp, the startup building an agentic development environment. Both numbers describe usage as of the case study.